Automatic stripping of previous thinking blocks on the Claude API does not remove thinking from a tool use cycle that is still open. Stripping is the default on Opus models before Claude Opus 4.5, Sonnet models before Claude Sonnet 4.6, and Haiku models through Claude Haiku 4.5. On those models, the thinking block that accompanies a tool request remains in the input alongside its tool result until the next user turn, and it counts toward the context window for that time.